A searcher hoping to acquire a software business has been given the phone number of one of its clients. She wants to find out whether that client will stay, and how sensitive it is to price.

The `dd-meeting-prep` skill, from the private-equity plugin in Anthropic's anthropics/financial-services repository, suggests questions for this kind of customer reference call. They begin with history: how the customer found the company, why it chose the company, and what alternatives it evaluated. Next comes what the company does well and where it could improve.

Two questions speak directly to her concerns. On retention: "How likely are you to renew/expand? What would change that?" On pricing: "If they raised prices 10-20%, how would you react?" The skill also advises neutral wording in diligence meetings, so she should ask these without steering the answer.